**How a tool call pauses for approval in Claude Managed Agents**

Claude Managed Agents (beta) checks each tool call against a permission policy and records the outcome in the `evaluated_permission` field of the call's event. An outcome of `"ask"` means that the call is held until your application answers. Two situations produce it: the tool is under the `always_ask` policy, or it is under `auto`, where the server evaluates each call, and the server reached no determination.

The held call reaches you as an `agent.tool_use`, `agent.mcp_tool_use`, or `agent.custom_tool_use` event. A `bash` call paused by `always_ask` looks like this:

```json
{
  "type": "agent.tool_use",
  "id": "sevt_01def...",
  "name": "bash",
  "input": {
    "command": "pip install -r requirements.txt"
  },
  "evaluated_permission": "ask",
  "evaluation": {
    "type": "always_ask"
  },
  "processed_at": "2026-03-25T14:01:45Z"
}
```

Your answer is a `user.tool_confirmation` event. Its `tool_use_id` holds the `id` of the tool-use event, `result` is `"allow"` or `"deny"`, and `deny_message` explains a refusal. One `events` request can carry several confirmations.

An allowed tool then runs. Custom tools are the ones your application executes, so for those your code runs the tool and sends the result. A denied tool does not run, and the agent gets a tool result stating that the call was rejected, along with your `deny_message`. After every blocking call is resolved, the session continues.

When a call remains unanswered and the session has no other work, it emits `session.status_idle` with `stop_reason.type` set to `requires_action`. The array `stop_reason.event_ids` names the calls still waiting on you, and it includes custom tool calls that need a custom tool result.